A crop-monitoring company has one division on Claude Platform on AWS and another on Claude Models on Google Cloud (Anthropic managed). A developer wants a single admin library for both and needs to know what can be shared.

The library calls the Admin API, and two things must be configured per platform. Requests go to that platform's base URL, which on Google Cloud is the organization-level base URL. They carry that platform's credentials instead of the usual Admin API ones, such as a Console Admin API key.

The shared operations include:

- workspace create, get, list, update and archive on `/v1/organizations/workspaces`
- the telemetry destination endpoints
- `/v1/organizations/analytics/usage` and `/v1/organizations/analytics/cost`, the Usage and Cost Analytics API endpoints, which are in beta

Other endpoints vary: compliance settings are listed for AWS, and rate limit reads are listed for Google Cloud.